Resumable Messages, in beta on the Claude API, sets a rule for the requests that follow a fallback, meaning another model's takeover of a refused turn. Every complete content block goes back exactly as it was received. That includes complete blocks from the model that refused, even text that the application has removed from its display because the fallback model started it again. The rule holds after a retry with the resumption token and after server-side fallback.